Reading worker logs for an astronomy club's observation planner, a volunteer expected saves every 15 seconds like clockwork. Instead, the gaps are irregular, and one save followed a command that had nothing to do with notes.

This is how memory stores sync in self-hosted sandboxes on Claude Managed Agents (beta). The worker has no timer. After each call to a tool that runs in the sandbox, such as `bash`, `read`, or a custom tool, it checks whether the sync interval has passed since its last sync. That interval is 15 seconds by default, and the triggering call does not have to touch memory.

When enough time has passed, the sync works in both directions: memories changed in the store are written to disk, and files that the agent changed are uploaded. The interval is a floor between syncs, not a schedule.